On a tabletop-adventure site, the narrator agent's words flow onto the screen as they are written, but the helper that voices the innkeeper shows no live text at all. The developer turned previews on for the main connection and expected them to cover everyone.

In Claude Managed Agents (beta), previews come from the `event_deltas[]` parameter, and a connection previews only the thread that it is reading. A child thread's previews never reach the session-level stream at `/v1/sessions/{session_id}/events/stream`.

The innkeeper is a subagent with a session thread of its own, so it needs its own connection. Open `/v1/sessions/{session_id}/threads/{thread_id}/stream` with the same `event_deltas[]` parameter that the session-level stream accepts, and the subagent's text can be shown while the model generates it. The thread's ID comes from `session_thread_id` on the `session.thread_created` event.